**Support thread: `ant` built with Go, but the shell can't find it**

**Ticket from Noor:** I was given the admin role in our Claude Console organization and want to sign in with the `org:admin` scope. I built the `ant` CLI from source on Linux and the build finished, but typing `ant` finds nothing.

**Reply:** Your role is the right one, since a person needs the admin role for that scope. The other requirement is the latest CLI version. Please confirm that you are on Go 1.26.11 or later, which the source install requires, and that you used this command:

```bash
go install github.com/anthropics/anthropic-cli/v2/cmd/ant@latest
```

**Noor:** Yes to both.

**Reply:** Then the likely cause is your `PATH`. `go install` puts the binary in `$(go env GOPATH)/bin`. If that directory is missing from `PATH`, add it:

```bash
export PATH="$PATH:$(go env GOPATH)/bin"
```

**Noor:** That fixed it. How do I tell later on whether my copy is still current?

**Reply:** Run `ant --version` and hold the output against the newest release listed at https://github.com/anthropics/anthropic-cli/releases. If you would rather skip Go next time, the install script covers macOS, Linux and WSL:

```bash
curl -fsSL https://platform.claude.com/install/ant.sh | sh
```

Colleagues on macOS can also use Homebrew with `brew install anthropics/tap/ant`.

One caution before your first session: the sign-ins you have used so far each worked in a single workspace. An admin sign-in is different, because it can make changes across the entire organization.